Preparing a year-in-review note, a startup founder wants to know how the company's crypto holdings shifted between the oldest and newest saved records. The TRES Finance Asset Balances - Archives report (`ARCHIVED_BALANCES`) contains balance snapshots, and the playbook of the `tres-report-analyzer` skill in the TRES Finance plugin for Claude Code describes how Claude should read them. The Summary tabs yield the total fiat value at the snapshot date and the top holdings. From the `raw_data` tab, Claude is told to give the date range of the snapshots present, compare the earliest snapshot with the latest to find which assets grew most and which declined, and note any assets that appeared or disappeared between snapshots. It also compares Historical with Running balances and counts the discrepancies.